A pastry chef has heard that an AI assistant can be linked to his Scalable account. Before trying it, he asks when the assistant would gain access and what it could do afterwards.

The feature is called Agentic Investing. According to the Scalable Capital plugin listing in the Claude marketplace, "Agentic Investing connects your Scalable account to Claude once you have authorised it. Claude can then view account information and place orders." His authorisation therefore comes first, and two abilities follow from it: reading account information and placing orders. For orders, the listing tells users to confirm each one in chat and approve it in the Scalable App on their phone. It also cautions that AI makes mistakes and that he bears the risks of investing.